A travel writer has been tuning the road trip planner quickstart from Anthropic's claude-quickstarts repository. He rewrote the instructions for the agent that critiques itineraries and asks how the change reaches the agent that drafts them.

The quickstart has a planner agent and a reviewer agent, and the planner's `multiagent` coordinator roster names the reviewer. To apply his edit he re-runs `./agents/setup.sh`, which runs `ant apply`. An agent update made this way is a new version of that agent, and new trips pick it up.

Because he changed the reviewer, one more thing happens: a reviewer update also re-pins the planner's roster, which holds the reviewer's ID and version. He then starts a new trip to see the edit in use.